**Listening to a meeting in the Zoom Meeting SDK Web Client View**

Client View is the full-page form of the Zoom Meeting SDK for the web. It is driven through one global object, `ZoomMtg`, and its API is callback-based. The Client View skill in the partner-built Zoom plugin (repository anthropics/knowledge-work-plugins) describes two ways to learn about a running meeting: subscribing to events and calling getter methods.

Every subscription has the shape `ZoomMtg.inMeetingServiceListener(eventName, (data) => {...})`. Three events cover recording and sharing. `onRecordingChange` reports recording status, `onShareContentChange` reports share content, and `receiveSharingChannelReady` fires when the sharing channel is ready. The last of these does not begin with `on`.

Breakout rooms have their own event, `onRoomStatusChange`, whose status codes are 2 for InProgress, 3 for Closing and 4 for Closed.

```javascript
ZoomMtg.inMeetingServiceListener('onRoomStatusChange', (data) => {
  // status: 2=InProgress, 3=Closing, 4=Closed
  console.log('Breakout room status:', data);
});
```

Five more events cover other parts of the meeting: `onJoinSpeed` delivers join metrics, `onVbStatusChange` gives virtual background status, `onFocusModeStatusChange` tracks focus mode, `onPictureInPicture` reports picture-in-picture (PiP) status, and `onClaimStatus` reports host claim status.

Getter methods answer a question when they are called. `ZoomMtg.getCurrentUser({ success })` places the user at `res.result.currentUser`. `ZoomMtg.getAttendeeslist({})` fetches all attendees, and its "list" is spelled with a lowercase "l". `ZoomMtg.getCurrentMeetingInfo({ success })` returns meeting information, and `ZoomMtg.getWebSDKVersion({ success })` returns the SDK version.